**Getting a 400 on `user.tool_confirmation`. My handler confirms every tool event it sees. What's wrong?**

The handler is confirming calls that never asked for approval. In Claude Managed Agents, tool-use events carry `evaluated_permission`, the outcome of the permission check: `"allow"`, `"ask"` or `"deny"`. A `user.tool_confirmation` is accepted only for an event marked `"ask"`, and one sent for any other event is rejected with a 400. Filter on that field before you respond.

The rule also covers calls that the server denied under the `auto` permission policy, the mode in which the server evaluates each call itself. Sending `"result": "allow"` for such an event returns a 400 too, because your client cannot override that denial.